**Q: Whenever `claimed` rejects on a `SpareProcess`, I just resend the prompt with `query()`. Is that always the right fallback in the TypeScript Agent SDK?**

Not for every rejection. On this alpha handle, returned by `prewarm()` in SDK v0.3.282 or later, check the rejection message first.

If it starts with `option_not_applied`, the session is running, only without the `model` or `maxThinkingTokens` you requested. After any other rejection your prompt hasn't run, and starting the session with `query()` is the correct fallback.

```typescript
try {
  await spare.claimed;
} catch (err) {
  if ((err as Error).message.startsWith("option_not_applied")) {
    // Session is running without the requested model or maxThinkingTokens
  } else {
    // Prompt hasn't run: start the session with query()
  }
}
```

In this code, `spare` is the `SpareProcess` on which you already called `claim()`.